# Troubleshooting: Cowork cloud sessions and event content

These entries cover Cowork OpenTelemetry monitoring on Team and Enterprise plans. Content in events is governed by the organization's **Content capture** checkboxes and by the `otlpContentCapture` key on each device.

**A cloud session carries content that the device key omits.**
The key reaches a cloud session only when the session starts from Claude Desktop and Claude Desktop sends the key's list at startup. Without the list, or when the session starts on the web or in the mobile app, the checkboxes are the only control. If the saved selection includes a kind of content, don't depend on the key alone to withhold it in the cloud. Save a selection without that content.

**The key works locally but not in the cloud.**
Compare Claude Desktop versions. The key needs 1.15962.0 for sessions on the user's computer but 1.22209.3 for cloud sessions, and earlier versions ignore it. The checkboxes need 1.26832.0 for sessions on the user's computer.

**No events arrive from cloud sessions or chats.**
Cloud sessions, and chats in the unified Claude experience, send only to a collector that meets the collector requirements for cloud sessions. Check, among other things, that the **OTLP endpoint** URL starts with `https://` and uses a hostname that resolves in public DNS.

**Prompts appear although User prompts is clear.**
Look at **Full model API traffic** (`rawApiBodies`). Its request and response bodies include prompts, responses, tool inputs, and tool results regardless of the other checkboxes.

**API bodies appear for only some cloud sessions.**
That is expected. Sessions on the user's computer carry them, some cloud sessions do, and chats don't.